Planning a large asynchronous job on the Claude API raises two practical questions: how much fits in one submission, and how long the output can wait to be fetched. A 300 MB set of requests is too big for a single batch even if it contains only 20,000 entries, because the caps are 256 MB or 100,000 requests. For the output, count 29 days forward from the batch's creation. The Message Batches API keeps results available for that long.